Kwame has just joined a team where colleagues ask whether a release is cleared to ship and argue about who must confirm that the API meets the app's expectations. He needs a knowledgeable helper for these conversations. In the Swagger Contract Testing plugin from the Claude marketplace, the pactflow skill is the expert assistant for PactFlow and Pact contract testing. It is meant to be used whenever the user mentions topics such as PactFlow, Pact, contract testing, consumer-driven contracts, provider verification or can-i-deploy. Kwame's questions about can-i-deploy or provider verification fall directly within that list, so with the plugin added to Claude, naming those topics in his request matches what the pactflow skill is intended for.